**Usage carries over, model access switches at once**

A Claude for Government user can lose access to a model in an instant while keeping all the usage they have already accumulated. What they have used is not cleared; it is compared with a different limit starting from their next request, and any model outside the newly allowed set stops being available right away. This is the effect of moving the user from one seat tier to another on the **Users** page.